**I log in to Claude Code with an API key. Am I right that I can send my current session over to the desktop app?**

You are right. An update from the week of December 14–18, 2026 lets people who sign in to Claude Code with an API key or a Console account copy their session to Claude Desktop. Type this command in the session:

```
/desktop
```

Nothing is copied right away, because `/desktop` asks you before it copies anything. The API key and the Console account are the two sign-in methods that Anthropic named for this update in its changelog post dated Dec 19, 2026.